Priya writes the import job that copies her university department's Claude settings history into a database. She needs to define columns for how long different kinds of content are kept, and she would rather not guess the allowed values from the few samples she has.

Those changes come from the Compliance API activity feed (`GET /v1/compliance/activities`) as `data_retention_periods` entries in the `updates` of a `claude_organization_settings_updated` activity. The values in each period object are fixed. `data_type` is one of `"all"`, `"artifact_private"`, `"artifact_shared"`, `"chat"` or `"project"`. `timescale` is one of `"day"`, `"month"` or `"indefinite"`; there is no week or year option. `duration` is a number from -2147483648 to 2147483647, so her column must accept that whole range, negatives included.

```json
{"data_type": "artifact_shared", "duration": 90, "timescale": "day"}
```